A gallery curator who wants an original generative piece fears she will receive the sample artwork with a few colors changed. Anthropic's algorithmic-art skill (anthropics/skills repository) ends with a critical reminder aimed at this outcome. It tells Claude that the template, `templates/viewer.html`, is the starting point, not inspiration, and that the algorithm is where something unique gets created. Claude should not copy the flow field example. It should build what the algorithmic philosophy demands, meaning the written description of the computational approach made for her request. The reminder has a second half: Claude does keep the exact UI structure and Anthropic branding from the template. Under these instructions, the curator's piece has the template's interface around an algorithm written for her philosophy.